A newly hired engineer at Medallion is asked to turn an insurer sign-up process into product logic and finds that no manual tells him when a medical group is allowed to enroll. His difficulty is typical of the work. According to Anthropic's September 14, 2026 article on Claude Tag in healthcare, much of Medallion's credentialing, licensing, and payer enrollment work rests on arcane, undocumented rules. One example is which payers require a minimum number of credentialed providers before a group can enroll; state-specific regulations are another, along with dozens of similar questions. Engineers need these answered before they can codify a process into the product. At Medallion, such questions can now be asked in Slack, where Claude Tag, Anthropic's beta Slack teammate, responds.